**I've built conditional totals with array formulas for years. When I have Claude for M365 add totals by region and month in Excel, should I tell it to keep that style?**

Ask for SUMIFS, COUNTIFS, and AVERAGEIFS instead. For conditional sums, counts, and averages, these functions calculate much faster than array formulas. The choice matters with Claude for M365 because Claude sends each step to Excel and waits for it to finish, and some formulas force Excel to recalculate far more cells than others.

Name the functions in your request. For example: "Add totals by region and month using SUMIFS, and order counts using COUNTIFS, not array formulas." Lighter formulas shorten the time Excel needs for each step.